**One second, then a new stream: failure handling in a Managed Agents client**

After most streaming failures, the Python reference loop for Claude Managed Agents (Python 3.11 or later, `anthropic` 2.19.0 or later) pauses for 1 second and connects again. That covers 408, 409, 429, server errors, errors without a status code, and error events delivered within the stream, which report status 200. The remaining 4xx statuses are raised and end the loop. The exception class examined is `APIError` from the `anthropic` package, caught around the beta `sessions.events.stream` block, and the fatal test is:

```python
if 400 <= status < 500 and status not in (408, 409, 429):
    raise
```